The initiating-coverage skill's quality checklist, in Anthropic's anthropics/financial-services repository, requires page 1 of an initiation report to hold 3-4 paragraph-length bullets, each using the ■ character and a bold header. The page also carries a financial and valuation metrics table with 2-3 years historical and 2 years projected, and all its visuals have source lines. In that table, and for all years throughout the report, actuals take an "A" suffix and estimates take an "E" suffix.